**Q: If I set `allowUnsandboxedCommands` to false in Claude Code, is absolutely everything Claude runs sandboxed?**

Not quite everything. With `sandbox.allowUnsandboxedCommands` set to `false`, Claude Code ignores `dangerouslyDisableSandbox`, the parameter Claude uses to retry a command outside the sandbox. It does so when the value in effect comes from user settings, the `--settings` flag, or managed settings. When the value comes from a project or local file, the same holds by default.

Two qualifiers remain. The guarantee covers the time while the sandbox is running. And a command that matches an entry in `sandbox.excludedCommands`, the list of command patterns that run outside the sandbox, is still exempt. Apart from those matches, the commands Claude runs are sandboxed.